**Business-pulse and recurring cadence**

In Anthropic's small-business plugin, business-pulse carries its own scheduling. The skill's instructions say: "Scheduling is a property of this skill, not a reason for a separate command." They also set a limit on how Claude proposes a recurring cadence for the pulse, the skill's one-page business snapshot. Claude is told to make the offer once, after a pulse the owner found useful, and not to ask twice.